**Claude Code says the organization has been disabled. Which of my credentials is it even talking about?**

The API turned down the request because the credential Claude Code sent belongs to a disabled organization, and the opening words of the message tell you where to look. If it begins with `Your ANTHROPIC_API_KEY belongs to a disabled organization`, inspect the `ANTHROPIC_API_KEY` environment variable for an old key, for instance one left over from a previous employer or project. If it begins with `API Error: 400`, as in `API Error: 400 ... This organization has been disabled.`, look at your other credentials, such as your saved login or a key supplied by an `apiKeyHelper` script. Running `/status` in a session shows the credential in use.